A value like `"end_turn"` appears late in a streamed Claude Messages API response, so code that records the stop reason from the first event stores null. That first event, `message_start`, supplies the message `id`, the `model`, the `assistant` role and an empty `content` array, with `stop_sequence` null as well. The event to read for the stop reason is `message_delta`, for example `{"type": "message_delta", "delta": {"stop_reason": "end_turn", "stop_sequence":null}, "usage": {"output_tokens": 15}}`. Token counts in that event's `usage` are cumulative.